The voting record for a Model Context Protocol (MCP) Specification Enhancement Proposal (SEP) lists two things: the eligible voters and the revision being voted on. The revision matters because of what happens when a proposal changes materially during the Core Maintainer vote. In that case the SEP returns to review, and votes cast for the earlier revision do not carry over.